Anthropic's announcement of Claude Mythos 5.2 in AWS GovCloud (US), published on November 30, 2026, states that government agencies must protect the services they provide from being disrupted by cyber attacks. It names critical services that support benefit payments, emergency response and public health. In that setting, Anthropic says, Claude helps teams know where they are vulnerable and what to fix first.